**Before we connect Claude to our Datasite data room, I'd like the exact list of operations that the plugin exposes. How many tools are there, and what are they called?**

The Datasite plugin in the Claude marketplace provides 19 tools for managing an M&A virtual data room. In alphabetical order, they are:

- `acceptDisclaimer`
- `createContent`
- `getAccessControl`
- `getMembers`
- `getProjectOverview`
- `getQAStatus`
- `grantFeatureAccess`
- `inviteUser`
- `listFolderContents`
- `listProjects`
- `listSubscriptions`
- `manageQuestion`
- `manageRole`
- `searchDocuments`
- `setupProject`
- `updateContent`
- `updateMembership`
- `updatePermissions`
- `uploadContent`

You direct the work in natural language: the Datasite listing says tasks such as inviting users, searching documents and tracking buyer Q&A are all done that way.